Memory access from your own worker needs a credential tied to one session, since the memory store endpoints of Claude Managed Agents (beta) turn away the environment service key. A claimed work item can carry that credential, which stands in for the service key. Treat it narrowly: deliver it to the one sandbox handling the session, never bake it into an image or write it to a shared volume, and never log it. The field is `secret`, spelled `Secret` in C# and Go.